A reviewer reading a tunnel proxy configuration should check whether SSRF (server-side request forgery) protection is still in force. For MCP tunnels on Claude Platform (research preview), this allowlist disables it entirely:

```yaml
upstream:
  allowed_ips:
    - 0.0.0.0/0
```

Outside local testing, that form is to be avoided. If the goal was to reach one legitimate upstream MCP server, swap `0.0.0.0/0` for the narrowest CIDR covering that server's address, and list any RFC1918 private ranges other upstreams use, because `upstream.allowed_ips` overrides the default.